On his desktop, a freelance translator named Olu keeps a text file of reminders: formal tone, British spelling, check the client glossary first. He pastes it at the top of every Claude Cowork task and sometimes forgets.

Those reminders belong in Instructions, the standing rules a user writes for how Claude should work. They cover things like tone, formatting, which sources to check first and conventions to follow. Olu can set them at two levels. Instructions for Claude apply to every task he runs, so British spelling goes there. Project instructions apply only inside one Project, on top of the first level, which suits a single client's glossary rule. An organization may add a third level, Organization instructions, which an owner sets on Team and Enterprise plans and which apply alongside a member's own instructions.